You paste a credential into your deployment, start the stack, and the tunnel fails to connect. For MCP tunnels on Claude Platform, a feature in research preview, the first move is to read the logs from cloudflared, which handles the outbound link to the tunnel edge. Then consider whether the value was miscopied, left out altogether, or already past its expiry. All three are common connection blockers involving `TUNNEL_TOKEN`.